**Permissions entry in the Claude Code VS Code command menu**

**Permissions**, available in the Claude Code VS Code extension's `/` command menu from extension v2.1.269, displays the session's Allow, Ask and Deny permission rules. It lets you add or remove rules in your user, project or local settings. Rules that come from other sources, such as managed settings or approvals made for this session only, can't be edited through it.